A marketing operations developer has working code for Zoom meeting streams and now has to support the company's product launch webinars. She assumes a webinar will arrive with its own identifier field and starts looking for one. The Zoom plugin's RTMS webhooks reference, in Anthropic's knowledge-work-plugins repository, corrects that assumption: webinar payloads use `meeting_uuid`, not `webinar_uuid`.

Zoom sends `webinar.rtms_started` when the RTMS stream is ready for a webinar. Its `object` holds `meeting_id`, `meeting_uuid`, `host_id`, `rtms_stream_id`, `server_urls` and `signature`, the same fields as in the meeting event. The signature and the connection flow are identical to those for meetings. Her code can therefore keep reading `meeting_uuid` from the payload and connect the same way, with the event name as the visible difference.